Before discarding old messages in favor of a summary, a harness should confirm that the summary exists. A status of 200 is not that confirmation, because the Claude API also answers 200 when its summarization call produced nothing usable. In that case `content` has no items, the `compaction` block is absent, and `stop_reason` passes through the underlying call's own value. This applies to on-demand compaction, the beta `compact-2026-09-04`, where only a returned `compaction` block shows that a summary was written.